**Somebody removed a Cowork scheduled task, and now its past runs are missing from our Compliance API pulls too. Can the Activity Feed tell me who did it?**

No. The Activity Feed does not record when a user creates, edits, or deletes a scheduled task. That applies to Cowork scheduled tasks and to Claude Code cloud scheduled tasks, and no Compliance API endpoint lists either kind for an organization.

The missing runs are expected: deleting a task also deletes the sessions that its runs started, and deleted remote sessions can't be recovered. While a Cowork task exists, its cloud runs appear as remote sessions, each with a `scheduled_task_id` field identifying the task. Export those sessions beforehand if you want to keep them.